Doors and badges count as physical access controls, role-based restrictions count as technical ones, and need-to-know rules count as organizational ones. A confidentiality legend placed on a document, on code or on data falls under a separate measure called marking. These categories come from the trade secret mode of the ip-legal plugin's infringement-triage skill, which Anthropic publishes in its claude-for-legal repository and which directs Claude to review both measures when listing how a claimed secret was protected.